**When moderation must be both perceptive and quick**

Some applications cannot wait for a person to review each user post, yet also cannot afford to misread tone, intent or context. Human moderators read meaning very well, and their drawback is review time. Simple pattern matching and bag-of-words models have a different weakness, since they frequently miss what the writer meant. Needing both comprehension and fast verdicts is a key indicator for moderating content with an LLM such as Claude, which addresses the two needs at once.